With AWS credentials, a heartbeat for a self-hosted environment work item is sent as a SigV4-signed POST. In curl, `--aws-sigv4` sets up the signing, `--user` passes the access key ID and secret access key, and headers carry the session token and workspace ID:

```bash
curl https://aws-external-anthropic.$AWS_REGION.api.aws/v1/environments/$ENVIRONMENT_ID/work/$WORK_ID/heartbeat \
    -X POST \
    -H 'anthropic-version: 2026-10-21' \
    -H 'anthropic-beta: managed-agents-2026-04-01' \
    --aws-sigv4 "aws:amz:$AWS_REGION:aws-external-anthropic" \
    --user "$AWS_ACCESS_KEY_ID:$AWS_SECRET_ACCESS_KEY" \
    -H "x-amz-security-token: $AWS_SESSION_TOKEN" \
    -H "anthropic-workspace-id: $ANTHROPIC_AWS_WORKSPACE_ID"
```

This is how the beta Record Heartbeat endpoint is called on Claude Platform on AWS.